**Getting a new agent's ID into a shell variable**

A script that creates a Managed Agent (beta) usually needs its ID afterwards as plain text, with no surrounding quotation marks. In `ant`, the command-line tool for the Claude API, two flags get there. First select the single field with a GJSON path (a JSON query expression) through `--transform`, then ask for the string unquoted, the way jq does it, by adding `-r`, short for `--raw-output`.

```sh
AGENT_ID=$(ant beta:agents create --name "My Agent" --model '{id: claude-sonnet-5-6}' \
  --transform id -r)
```

The same pairing captures other scalar fields of a response.